**What an MCP server sends to report progress**

When a server in the Model Context Protocol (MCP, version 2026-07-28) tells a client how far a request has advanced, it repeats the token the client supplied as `progressToken` and gives the amount completed so far as `progress`. It can add `total` and `message`, or leave both out. These values go in the `params` of a notification whose method is `notifications/progress`. Without the optional values, it reads:

```json
{"jsonrpc": "2.0", "method": "notifications/progress", "params": {"progressToken": "abc123", "progress": 50}}
```